Peer context in the Valuation Snapshot of the S&P Global tear-sheet skill's Equity Research Tear Sheet depends on what data is at hand. If the user provided comparable companies (comps), the table gains a column for each comp, or a single "Peer Median" column when there are 3+ comps. If the user gave no comps but the tools return peer data, a Peer Median column is included. With neither, the table shows only the company's own multiples.